Priya maintains a Python agent that works through insurance claim forms with tool calls. To keep requests small, she wrote a function that drops the oldest messages, and the agent now forgets what it already finished.

The Anthropic Python SDK (`anthropic` 0.74.1 or later) offers automatic context compaction. When she passes `compaction_control` to the beta tool runner and token usage exceeds the threshold, the model writes a summary in `<summary></summary>` tags. That single message replaces the entire history.

```python
runner = client.beta.messages.tool_runner(
    model=MODEL,  # her model name
    max_tokens=4096,
    tools=tools,
    messages=messages,
    compaction_control={"enabled": True, "context_token_threshold": 5000},
)
```

In the support-ticket run of the Claude Cookbook tutorial "Automatic context compaction" (November 24, 2025), the message count went from 31 to 1 at the first compaction and from 15 to 1 at the second. This SDK-based method suits older models or a cheaper summarization model. For Opus 4.6, Anthropic recommends server-side compaction.